BillingMart is a plugin listed in the Claude marketplace. Its listing calls it the "BillingMart.com MCP Server" and sums up its scope as invoice drafts, estimates, client lookup, expenses and billing reports. The server links Claude to the BillingMart workspace of the person who connects it, and the marketplace entry carries an "Add to Claude" link.